"Did somebody negotiate a special deal for us?" The question comes from the product manager of a moving-company quote assistant, who spotted a badge in the Claude Console and is ready to promise a franchise partner far more capacity.

The badge is no evidence of one. On the **Rate limits** page, every organization on Claude Platform on AWS displays **Custom tier**, regardless of the usage tier it is actually on. A new organization placed on the Start tier shows the same label as one that has moved higher. Because a usage tier determines both the rate limits and the monthly spend cap, planning should not lean on the badge. The page itself lists the rate limits, and those figures are the ones to compare with the partner's expected volume.